`workflows.predefined_agents` can be left out of a Claude Managed Agents (beta) agent's configuration. The list offers existing agents to dynamic workflow runs, but a run works without it: the workflow, which the session's agent writes, then defines every agent it runs. Each of the run's threads runs one agent, and the server creates those session threads as the workflow needs them. This block enables workflows with no list:

```json
{"multiagent": {"type": "multiagent_20261001", "workflows": {"type": "enabled"}}}
```